A bakery runs its wholesale ordering agent from one system prompt that describes products and delivery days. For the holiday week, the developer wants to swap in an entirely new prompt on sessions that are already open.

Claude Managed Agents does not allow that swap. System-level instructions come from two places. The `system` field on the agent definition sets the top-level system prompt, and it stays fixed for the session's lifetime. The `system.message` event adds to the session's system context as a `role: "system"` turn, leaving the original prompt in place.

For open sessions, the bakery can send a `system.message` to `POST /v1/sessions/{id}/events` saying "This week, deliveries run Monday and Wednesday only." It applies to the accompanying turn and every later one. The text should be written as an addition to the existing prompt. The event is model-gated: Claude Sonnet 5.5 accepts it, and Claude Sonnet 5 does not.